Escaped quotation marks inside a tool result are a sign that records were serialized to text. When Claude's code calls a tool through the Claude API's programmatic tool calling, which needs `code_execution_20260120` or later, rows such as customer C1 with revenue 45000 and 23 orders are sent back as one string of JSON, and the running code receives it. The string is the `content` of a `tool_result` block in a `user` message:

```json
{
  "type": "tool_result",
  "tool_use_id": "toolu_abc123",
  "content": "[{\"customer_id\": \"C1\", \"revenue\": 45000, \"orders\": 23}, ...]"
}
```